To get enforcement of the preserved-thinking check on every test request to the Claude API, plus a report in each response, two things must be present each time. One is the beta header `anthropic-beta: thinking-binding-controls-2026-08-01`. The other is an explicit `"prefix_mismatch_behavior": "drop_block"` inside `thinking.block_binding`. Preserved thinking requires the conversation before a `thinking` block to be unchanged, and with `drop_block` the reasoning after an edit point is dropped, so the test slice shows which conversations break.